Fine-grained tool streaming on the Claude API, enabled per tool with `eager_input_streaming`, sends a tool's input without buffering or validating it first. As a consequence, the client might receive JSON that is partial or invalid. Client code should accumulate the fragments into one string and guard the JSON parse, so that input which cannot be parsed is handled instead of being assumed valid.